**Q: Our product manager wants Claude to be more deliberate on hard questions but doesn't want pages of reasoning in our app. Are those two wishes compatible?**

They are. The Claude API feature you want is called thinking: Claude reasons through the problem first and gives its answer afterward. How much of that reasoning you see is your choice as the developer.

Reasoning comes back in `thinking` blocks, separate from the `text` blocks. If your app also uses tools, what you show users doesn't change what you send back. When you return a tool result, include the entire assistant message, with each `thinking` and `redacted_thinking` block in its original order, because Claude continues the same response from that reasoning.